The Flexpa connector for Claude, listed in the Claude marketplace, retrieves a user's health record once that user has authorized access. According to its listing, Flexpa gets the record directly from the source that holds it and returns it as one normalized FHIR record. FHIR is the format of the returned record, and authorization by the user is the step that comes before retrieval.